A gardener who runs a small Etsy shop has added a single new item, a mug with a drawing of tomato vines. The product exists in Printify, but the wording is weak and she wants it improved without touching anything else in the shop.

For one item, the Print on Demand Listings for Etsy plugin in the Claude marketplace offers the `write-pod-listing` skill. It writes an Etsy title, 13 tags and a description for one print on demand product, such as a Printify T-shirt, mug or poster. The skill saves that text to Printify after the seller's approval, so the gardener sees the title, tags and description for her mug and agrees to them first. A separate skill in the same plugin, `write-many-pod-listings`, handles groups of up to 20 Printify products.